**Q: I'm laying out a question card for my Claude Agent SDK app and wondering how big it can get. How many questions and choices might Claude send in one go?**

Each `AskUserQuestion` call supports 1-4 questions, and each question has 2-4 options. `AskUserQuestion` is the tool Claude uses for clarifying questions, and its calls reach your app through the `canUseTool` callback. For a single call, your card therefore needs space for at most four questions with at most four of Claude's options apiece. Leave one more row if you display your own "Other" choice after those options so that users can type an answer. For forms or wizards that go beyond this multiple-choice format, the SDK's custom tools are the fit.